**Where to look when no event can be counted on**

Some situations leave a Claude API organization webhook endpoint (beta) uninformed about customer-owned storage. A late subscription might never hear of a failure that was already under way. A same-day wave of failures across your organization and others might cost you both storage events plus the emails. A failed default workspace encryption key, when it encrypts the endpoint's signing secret, name or description, might block all events until it works again. Getting the bucket through the Admin API helps each time: `status.healthy` reads `false` in the first situation, usually `false` in the second, and remains current in the third.